A business owner's agreement to a new connection means little if they haven't been told what it can see or change. So the description should come first, in words like these example lines about a Zapier connection to ServiceTrade: "It'll see work orders and customers. It can't change anything or see billing." Stating the scope before the connector exists, and not waiting for the owner to ask, is what Anthropic's Small Business plugin instructs Claude to do through its build-connector skill.